Ingrid is prototyping a system in which one model call plans travel itinerary styles and further calls write each itinerary. She has stalled on whether the planner and the writers need different models.

The Claude Cookbook recipe on the orchestrator-workers pattern (December 19, 2024) uses a single model for both roles. The orchestrator is the LLM that plans subtasks, and the workers are the LLMs that carry them out. The recipe's Python code sets one constant and describes `claude-sonnet-5-5` as fast and capable:

```python
MODEL = "claude-sonnet-5-5"  # Fast, capable model for both orchestrator and workers
```

That constant is the default for the `model` argument of the recipe's `FlexibleOrchestrator` class. The class stores it as `self.model` and passes it to the orchestrator call and to every worker call, so Ingrid can start with one model name throughout.